The `stream` argument of `messages.parse()` and `beta.messages.parse()` no longer exists in the `anthropic` Python SDK 1.x. Setting it to `True` never streamed anything in 0.x. A call with `stream=False` only needs the argument deleted. A call with `stream=True` moves to the `messages.stream()` helper, which supports the same structured-output types, such as the Pydantic model `Order` below.

```python
# 0.x
result = client.messages.parse(..., output_format=Order, stream=True)

# 1.x
with client.messages.stream(..., output_format=Order) as stream:
    message = stream.get_final_message()
```